For a morning email to the editors, a sports-recap site needs a single chunk of its Claude jobs, plus a marker noting where that chunk ended. Its first script looped over the job list and pulled in the whole history. The jobs are Message Batches, groups of requests submitted to the Claude API together.

A `for` loop directly over a list call in the Anthropic Python SDK fetches further pages as needed. To stay on one page, keep the returned object and read its fields: `data` holds that page's items, and `last_id` is the cursor (the position marker) for the next page.

```python
from anthropic import Anthropic

client = Anthropic()

first_page = client.messages.batches.list(limit=20)
for batch in first_page.data:
    print(batch.id)
print(f"next page cursor: {first_page.last_id}")
```

In async code, the call becomes `first_page = await client.messages.batches.list(limit=20)`.